**What happens without `claude-ssh-askpass`**

`claude-ssh-askpass` is the sign-in helper through which `ssh` shows its prompts in Claude Desktop 4.16336.0 or later on macOS and Linux. One prompt that depends on it is the question of whether to trust an SSH host key that isn't on record. When the helper can't start, Claude Desktop has no way to put that question to the user, and `ssh` refuses the host.